**Seeing a user's token usage over time**

To follow how each person's token consumption changes across days, hours or minutes in a Claude Enterprise organization, split the report into time buckets. Each user then spans several rows, one per bucket in which they had usage, and each row states its own `starting_at` and `ending_at`. The request must include `ending_at`, and minute-level buckets allow a range of no more than 24 hours. On the legacy Claude API endpoint `GET /v1/organizations/analytics/user_usage_report`, the parameter that does this is `bucket_width`, set to `1d`, `1h` or `1m`.